**Q: A classmate is taking the bar in Louisiana and I'm looking at Florida or Virginia. How different are those from the standard exam, according to Claude's law student plugin?**

All three appear in the `bar-prep-questions` skill's category of non-UBE state-specific exams, but they differ in degree. The skill, which belongs to the Law Student plugin in Anthropic's claude-for-legal repository, notes that Louisiana runs a civil-law exam that shares almost nothing with the Uniform Bar Exam (UBE).

Florida, Virginia and several other states are described differently. According to the skill, they keep state-specific essay days, either alongside the MEE (one of the three UBE components, with the MBE and MPT) or instead of it.